Reading ability in Python and YAML is sufficient for following the code in Claude Academy's course on evals (tests on your own cases). Python is used for the code, and YAML shows up in a single GitHub Actions workflow. The lesson containing that workflow, "Evals in production," takes familiarity with pull requests and CI checks for granted. These expectations apply to the course titled "Introduction to Evals."